A DevOps agent on the Claude API works through deployment checklists and appends a large batch of content in every turn. Each request pays to cache the whole conversation again, with `usage.cache_creation_input_tokens` near the full size. The developer diffs adjacent payloads and finds the shared history byte-identical.

The turn's shape can explain this. Prompt caching has a 20-block lookback window for finding the previous cache entry. A single turn that appends more than 20 positions pushes that entry out of the window, so every request rewrites the whole conversation. Nothing in the payload changed, which is why neither a diff nor cache diagnostics can localize the cause.

He should count the positions each turn adds. A run of parallel tool calls collapses to one position, as does a run of consecutive `tool_result` blocks. Turns above 20 positions call for explicit `cache_control` breakpoints on content blocks.